A session that risk detection flags in self-hosted Claude Managed Agents doesn't always produce an email. No message goes out when the rating is **Medium risk**. Other flagged sessions appear in the email that follows a daily check, provided email is configured. Those same sessions also count toward automatically pausing the agent when they were created within the past 24 hours. That treatment belongs to the **High risk** level.